# How to supply a custom protocol template

The clinical-trial-protocol skill in Anthropic's `anthropics/healthcare` GitHub repository lets a user bring their own protocol template. The offer comes during the Clinical Trial Initialization Skill (`references/00-initialize-intervention.md`), the stage that starts a new protocol by collecting details about the device or drug under study and creating the metadata file that all later steps use.

**1. Prepare the file.** A custom template is a file in .md format.

**2. Wait for Step 2.5.** After the intervention questions, Claude is told to show this prompt:

```
📋 Custom Protocol Template (Optional)

Do you have a custom protocol template you'd like to use for this project?

If you have a template file (.md format), you can:
- Drag and drop it into this chat now, OR
- Type 'skip' to use the default templates in the assets/ folder

Your choice (drag file or type 'skip'):
```

**3. Drag the file into the chat.** The skill then instructs Claude to note the file path or name in the conversation and to store a reference to it in the `user_provided_template` field of the metadata.

**4. Look for the confirmation.** Its wording is: "✓ Custom template received: [filename]. This will be used in protocol generation."

**To go without a template,** type 'skip'. Providing nothing has the same result: initialization continues with no custom template, and the default templates in the `assets/` directory are used. The step is optional, so either path leads on to the rest of initialization.